Henrik's employer sends all model traffic through an in-house proxy, and his shell profile points Claude Code at it. After an update he found that he could no longer operate his session remotely, and reinstalling changed nothing.

The feature he lost is Remote Control, and the cause is a deliberate change. Claude Code 2.1.196 (June 29, 2026) disabled Remote Control when `ANTHROPIC_BASE_URL` pointed at a non-Anthropic host. Henrik can see whether this applies by printing the variable:

```bash
echo $ANTHROPIC_BASE_URL
```

If the output is his company's proxy address, the condition is met. The change matched existing behavior: Remote Control was already disabled under `CLAUDE_CODE_USE_BEDROCK`, `CLAUDE_CODE_USE_VERTEX` and `CLAUDE_CODE_USE_FOUNDRY`. Moving from the proxy to one of those three provider settings would therefore not bring it back.